A summary might report a lease's dates and obligations faithfully yet use the wrong legal term or refer to a regulation incorrectly. The reverse can happen too, with flawless terminology wrapped around a misrepresented key point. These are different failures, so evaluation of Claude's legal summaries can test for them separately. Faithfulness to the document is called factual correctness, and correctness of terms and legal references is called legal precision.